Choosing `unrestricted` as the networking mode of a Claude Managed Agents (beta) environment removes the need to name sites in `allowed_hosts`, which makes it the option for jobs whose sites cannot be listed in advance. Its reach is broader than the web tools. Full egress, meaning outbound network access, goes to the whole sandbox and not just to `web_search` and `web_fetch`. Anyone building for a user should offer the mode with that warning rather than pick it for them, and should keep secrets and sensitive files out of the sandbox if the user accepts.